A Node.js backend can handle Zoom webhooks and perform API actions in one design by going through Rivet module clients. To build it, the partner-built Zoom plugin for Claude uses `rivet-sdk` with `zoom-oauth` and `zoom-rest-api`. The plugin's `zoom-general` skill, in the anthropics/knowledge-work-plugins repository, calls this scenario the Rivet Event-Driven API Orchestrator and links it to `use-cases/rivet-event-driven-api-orchestrator.md`.